Consider two agents built with Claude Managed Agents (beta). The first reports build results to a pair of APIs whose hostnames the developer already knows. The second must visit whichever vendor sites turn up during its task, and nobody can name them ahead of time. The first agent's cloud environment should carry an explicit host list, which lowers risk and is configured as `limited` networking with `allowed_hosts`. Only the second agent's situation justifies the mode that opens every host outside a general safety blocklist, called `unrestricted`.